The header `anthropic-beta: experimental-cc-routine-2026-04-01` is optional on the Claude Code routine fire endpoint, the experimental API at `POST https://api.anthropic.com/v1/claude_code/routines/{routine_id}/fire` that starts a saved routine. The endpoint accepts requests that include this beta header and equally accepts requests that leave it out. By contrast, `Authorization` and `anthropic-version` are required on every call.